**Q: I found a bug in a generated file in the Anthropic C# SDK. I assume I can't patch it there because the next regeneration will wipe my change out?**

That assumption is mistaken for this repository. The CLAUDE.md of anthropics/anthropic-sdk-csharp says generated files are safe to edit. When the generator produces new output, that output is git-merged with custom changes rather than overwriting them. The guidance is therefore to fix things where they live, which means editing the generated file itself when that is where the problem is. If your edit and the new generator output touch the same code, the collision is just a merge conflict.